A car dealership's lead tracker, built in PHP, needs each reply from Claude as an array it can insert into a database row. The developer has already attached a plain JSON schema to the request but doesn't know where the data comes back.

With structured outputs on the Claude API, the schema-conforming JSON arrives as the text of a text block in the message content. In the Claude PHP SDK, reading it takes two steps. First, search `$message->content` for an `\Anthropic\Messages\TextBlock` and throw if none exists. Second, decode that block's text:

```php
$textBlock = array_find($message->content, static fn ($block): bool => $block instanceof \Anthropic\Messages\TextBlock)
    ?? throw new \RuntimeException('Expected a text block in the response.');
$contact = json_decode($textBlock->text, associative: true);
```

`$message` is the value returned by `$client->messages->create()`. Passing `associative: true` yields a PHP associative array, so a boolean schema field such as `demo_requested` is read as `$contact['demo_requested']`.